**Regex or parser for pulling one argument out of a Claude tool call?**

*I only need the city name from the JSON text of the arguments Claude sends to my tool. A regex is one line. Good enough?*

No. Parse the JSON first and read the field from the parsed object. On the Claude API, raw string matching on a tool call's serialized input should never be used, because Unicode and forward-slash escaping differs between model versions. A pattern that matches one version's text can miss another's. The parser is just as short in Python:

```python
import json

raw = '{"city": "Montr\\u00e9al"}'
city = json.loads(raw)["city"]  # "Montréal"
```

In JavaScript, `JSON.parse(raw).city` does the same job. Either call resolves the escapes, so your code sees the value itself.